**Briefing for the reviewing attorney: reading a reg-gap-analysis remediation plan**

*What you are holding.* The remediation plan is the fifth and last step of the reg-gap-analysis skill in the privacy-legal plugin of Anthropic's claude-for-legal repository. Scoping, extracting requirements, diffing against current state and prioritizing come before it. The skill calls for the result to be saved as a dated document, so a record should exist even when the finding is "no gaps".

*Layout.* At the top sits the work-product header taken from `## Outputs` in the plugin's config file, and that header differs by user role. Next come the effective date and the date enforcement begins. Four parts follow:

- **Must-do before enforcement**, a table with Gap, Fix, Owner, Due and Status columns.
- **Should-do (lower risk, not blocking)**, in the same table format.
- **Already compliant**, which supports the "we're mostly fine" message.
- **Accepted gaps**, each with a documented rationale and who accepted the risk.

*Where to find the research status.* Before emitting the plan, Claude is told to check whether a legal research connector is reachable: Westlaw, an EUR-Lex or regulator-site connector, or a research MCP (Model Context Protocol) connector that the firm configured. If none is configured, or none returns results, that fact belongs in the **Sources:** line of the reviewer note. The skill forbids a standalone banner above the output, so look at that line. Individual citations keep their inline `[model knowledge — verify]` tags.

*What to verify first.* When citations come from training knowledge, the skill's sample Sources line identifies the highest-fabrication items in privacy gap analyses as new state-law effective dates, enforcement-begins dates and article/section pinpoints. Two of those correspond to the date lines at the head of the plan.